`anthropic_external_key` is a resource in the Anthropic Terraform provider, which is in public beta and installed from the address `anthropics/anthropic`. The resource manages a CMEK external key config belonging to the caller's organization. Such a config records the identity and auth coordinates of a KMS provider, with nested settings for AWS, Azure or Google Cloud. Configs are scoped to the organization rather than to a single workspace, and workspaces attach to a config.

```terraform
source = "anthropics/anthropic"
```